# Does the thinking block fix apply on my cloud provider?

Teams that reach Claude through Microsoft Foundry, Amazon Bedrock (bedrock-runtime included), Claude Platform on AWS, either the Google managed or Anthropic managed Claude Models on Google Cloud, or the Claude API itself are all covered. The model has to be one of these: Haiku `claude-haiku-5-5`; Sonnet `claude-sonnet-5-5` or `claude-sonnet-5-6`; Opus `claude-opus-5-5` or `claude-opus-5-6`; Mythos `claude-mythos-5-1` or `claude-mythos-5-2`; Fable `claude-fable-5-1` or `claude-fable-5-2`. For these models and platforms, the preserved-thinking fix for the "bound to a different conversation" 400 error is stable, though its `"drop_block"` step is sent with a beta header, `thinking-binding-controls-2026-08-01`.